Marta runs a small travel agency and spends her Monday mornings copying hotel details from a dozen websites into a spreadsheet. She already uses Claude for drafting itineraries and wonders whether there is something she could add to it that deals with pulling information off web pages.

The Claude marketplace on claude.com lists a plugin called Apify. Its one-line description reads: "Extract data from any website with thousands of tools." That wording is the listing's own claim, and it matches Marta's problem, since travel sites are among the kinds of website that the listing names.

To get it, she opens the Apify page in the marketplace's plugins area, at claude.com/marketplace/plugins/apify-773fbb, and selects the "Add to Claude" link, which opens in a new tab.